**What is needed before connecting a directory**

A verified domain comes first for any Claude for Government tenant that wants its directory synced: until at least one exists, no SCIM token can be generated. With that in place, the tenant administrator has no request to make of Anthropic. SCIM provisioning, the automatic push of users and groups from the agency's identity provider, is configured in full on the Identity and access page.